**Linking a new app installation to the Claude organization**

After a GitHub organization Owner installs the Claude GitHub App for Claude Code's Code Review, the installation may still need linking to the Claude organization. By then three choices have been made on GitHub: the organization that owns the repositories, the repositories the app may access, and approval of the permissions it requests. The browser tab comes back to Claude once the install is done. Where one more click is needed to make the link, the tab shows a button labeled **Finish connecting GitHub**.